Memory is a feature of the Claude apps that keeps track of a user's preferences, projects and working style, so that context carries forward across conversations. Anthropic described it in an article dated November 20, 2025, and gave two examples: if a user tells Claude that they prefer prose over bullet points, or that they are planning a Q1 launch, Claude will remember.